**Q: Which NetworkX graph class fits relations that Claude extracted? I was going to use a plain undirected graph.**

Use `nx.MultiDiGraph()`, which is directed and allows several edges between the same two nodes. The Claude Cookbook knowledge graph guide picks it in its Python pipeline for two reasons. Two entities can be connected by several distinct predicates, such as "launched from" and "operated by". Direction also matters: "Armstrong commanded Apollo 11" is not the same edge as "Apollo 11 commanded Armstrong".

```python
import networkx as nx

G = nx.MultiDiGraph()
```

Before loading relations, rewrite both endpoints of each one to their canonical names through the alias map, the dict from raw name to canonical name that entity resolution produced. That way edges attach to the merged nodes instead of name variants.